**Q: Go developer here. I'm running research-style analysis, not coding, on Claude Opus 5.6 at `xhigh` effort. What output limit should I set?**

Start at 64,000 tokens. That's the suggested starting point on Claude Opus 5.6 for work other than agentic coding at `xhigh` or `max` effort. For agentic coding, use 128,000, the model's maximum.

In Go and C# the field is `MaxTokens`. Java and PHP call it `maxTokens`, and elsewhere it's `max_tokens`. The numbers are large because thinking counts toward this limit even when the thinking content isn't returned to you, so the answer needs room on top of it. With limits of this size, stream the response.